While splitting one large C++ file into several smaller ones, a maintainer of a webinar tool finds that a new file no longer builds. The compiler reports that a video SDK type is undefined:

```
error C2027: use of undefined type 'ZOOMVIDEOSDK_NAMESPACE::IZoomVideoSDK'
```

The Zoom plugin's Build Errors Guide, in Anthropic's knowledge-work-plugins repository, attributes this Zoom Video SDK for Windows error to a missing include or a missing namespace. The fix covers both. He includes `zoom_video_sdk_interface.h`, then brings the SDK's namespace into scope in one of two ways: a `using namespace ZOOMVIDEOSDK_NAMESPACE;` statement, or `USING_ZOOM_VIDEO_SDK_NAMESPACE`. The two are alternatives, so either one does the job.

```cpp
#include "zoom_video_sdk_interface.h"

// Use namespace
using namespace ZOOMVIDEOSDK_NAMESPACE;
// Or
USING_ZOOM_VIDEO_SDK_NAMESPACE
```